Subtitles for a live cooking stream are translated one short line at a time, and the developer wants each line back with no deliberation beforehand. She asks whether a single switch stops Claude from reasoning first.

The Messages API on Claude Platform has one, with a condition. Thinking, the reasoning Claude can do before it answers, is on by default in that API, and this value turns it off:

```text
thinking: {"type": "disabled"}
```

It works only on models that accept `"disabled"`, and just a few models allow thinking to be turned off. She needs to confirm that her model is one of them before shipping the setting.

Lowering effort, the control over how readily and how deeply Claude thinks, is the better first step. If she does switch, changing the thinking type between requests makes cached messages miss.